**Why some Agent SDK tool calls overlap and others wait**

Calls that change state could conflict with each other, so the Claude Agent SDK executes tools such as `Edit`, `Write` and `Bash` one after another. Calls that only read can overlap: `Read`, `Glob`, `Grep` and MCP tools marked read-only are able to run at the same time. This split, known as parallel tool execution, comes into play when one turn contains multiple tool requests from Claude, and it holds in Python and in TypeScript.